A ski resort runs two Go services that call Claude on Amazon Bedrock: an older snow-report writer and a newer lift-queue announcer. To move both to Claude Platform on AWS, which Anthropic operates, a developer plans a quick find-and-replace of the last word in each import path.

That shortcut works for only one of them. The Go SDK package for Claude Platform on AWS is:

```text
github.com/anthropics/anthropic-sdk-go/v2/aws
```

The announcer uses `bedrock-mantle` and imports `github.com/anthropics/anthropic-sdk-go/v2/bedrock`, so swapping the final segment yields the right path. The snow-report writer uses `bedrock-runtime` and imports `github.com/anthropics/anthropic-sdk-go/bedrock`, which has no `/v2/` segment. Changing only its last word would produce a path different from the one above. Both services should import the full `/v2/aws` path and use the platform-specific client, which is in beta.